Every citation marked `[verify]`, and a reviewer note above each deliverable saying that sources weren't verified: that is the result of running Anthropic's regulatory-legal plugin (from claude-for-legal) with no research tool connected. The plugin remains usable in that state, but it carries out less of the verification itself. Because the citation guardrails rely on such a tool, the regulatory-legal README recommends connecting one before anything else.